**Configuration review: Claude Desktop on 3P**

The settings below were proposed for Claude Desktop on 3P, the desktop app in third-party mode. The helper script, an executable that prints the inference credential, opens a browser for sign-in.

```json
{
  "userContentRendererUrl": "http://previews.example.com",
  "inferenceCustomHeaders": {
    "X-Tenant": "acme",
    "X-Api-Token": "abc123",
    "X-Session": "chat-42"
  },
  "inferenceCredentialHelper": "/opt/acme/get-token",
  "inferenceCredentialHelperArgs": ["--secret", "s3cr3t"]
}
```

**Preview origin.** `userContentRendererUrl` (string, since 1.24012.0) is the HTTPS origin of the server that artifact and file previews load from, so the `http://` value needs to become `https://`. Removing the key makes previews load from www.claudeusercontent.com.

**`X-Tenant`.** Approved. `inferenceCustomHeaders` (since 1.8089.0) is meant for routing and tenant headers, which it adds to every model request.

**`X-Api-Token`.** Remove it. This key is stored and distributed as plain configuration, so no credential belongs there. Tokens and per-user values should come from the helper script, printed as JSON with a `headers` field. On a conflict with `inferenceCustomHeaders`, the script's header wins.

**`X-Session`.** This cannot vary as intended. A chat, task or Code session cannot get its own header value from `inferenceCustomHeaders` or from the helper script; a tag in `usageTags` is the feature that allows it.

**Arguments.** `inferenceCredentialHelperArgs` (since 2.110.0) hands its entries to the script in order, one argument each. The secret has to go, as arguments are visible to other processes on the device and in the diagnostic report. Unsetting the key runs the script with no arguments.

**Missing timeout.** The app waits 60 seconds for the script by default. Because this one opens a browser, raise `inferenceCredentialHelperTimeoutSec` (integer, since 1.8089.0) to a value within 1–600, for example 180.